Research programs evolve, and the free API credits first allocated to a program's organization ID may stop matching what its researchers need. When the shift in needs is significant, the program can raise the question of adjusting its allocation with Anthropic. The mechanism for starting that discussion is to submit an updated application to the AI for Science Program.